**Where does the user land after linking succeeds?**

*I'm used to OAuth flows, so I built a callback page for when the Verification Portal redirects back to us.*

No redirect is coming. Once the end customer links their user profile to their Anthropic organization, the Verification Portal shows **Profile linked** and they remain in the portal. From there they can look through the programs available to their organization and apply for them.

Anthropic doesn't notify you of the link either, so use your own interface to tell the customer to come back when they're done. Linking alone approves nothing; it only connects the profile to their organization.